# How to shape tool output for a script to read

In programmatic tool calling on the Claude API (code execution tool version `code_execution_20260120` or later, on a supported model such as Claude Sonnet 5.6), the first reader of a tool result is Python code that Claude wrote. Tools are presented as callable Python functions because Claude is trained on large amounts of code and can express loops, conditionals and chained calls as normal control flow instead of repeated model round trips. That code must be able to parse what the tool returns.

**1. Return string data that deserializes.** Machine-readable formats such as JSON work best. This reply carries a JSON array as a string:

```json
{
  "role": "user",
  "content": [
    {
      "type": "tool_result",
      "tool_use_id": "toolu_01",
      "content": "[{\"customer_id\": \"C1\", \"revenue\": 45000}]"
    }
  ]
}
```

While programmatic calls are pending, the message may hold only `tool_result` blocks, and each block's `content` must be a string or `text` blocks.

**2. Document the format in the tool description.** For the result above, state that the tool returns a JSON array of objects, each with a string `customer_id` and a numeric `revenue`.

**3. Let the code do the reduction.** Claude's script can filter a large output, aggregate it into totals, or save it to a file. The context window receives only the final output, such as the few customers with the highest revenue. Tools should still return only necessary data.

**4. Revisit steps 1 and 2 after a parsing failure.** A result that isn't parsed correctly calls for two checks: whether the returned string can be deserialized, and whether the description explains its format clearly.